The developer of an invoice-extraction service built on the Claude API has a list of speed ideas and little money for testing. She times one idea on a single request, estimates another from her logs, sees seconds saved on both, and is ready to ship.

Testing cheaply was right. In a measured latency search, where many changes are weighed on the workload's eval, each single change goes by the cheapest route that can see it. But a change timed on one request or sized from logs has shown seconds only. It says nothing yet about extraction quality.

Each such change still has to meet the eval once. That can happen inside a combination (a set of changes switched on together), or in the later step that removes each kept change once. The passes of that step also add, once, any change that hasn't yet met the eval.